**Q: My understanding is that escalation-flagger writes the approval request but stops short of sending it. Correct?**

Correct. The escalation-flagger skill, part of the commercial-legal plugin in anthropics/claude-for-legal, makes that its final instruction: "Do not send. Draft it, show it, let the lawyer send." Its instructions to Claude run in five steps:

1. Load the Escalation section of the practice profile at `~/.claude/plugins/config/claude-for-legal/commercial-legal/CLAUDE.md`.
2. Characterize the issue.
3. Match it to the escalation matrix and name the approver.
4. Draft the ask, meaning the message that requests the approver's decision.
5. Do not send it.

The lawyer sees the draft and is the one who sends it.